Hunting for flaws in software is how Leila earns part of her income, and she tracks each weekend's work by expected payout. After finding a jailbreak that gets Claude past its safety behavior, she sees that Anthropic accepts such reports on HackerOne and starts to pencil a reward into her spreadsheet.

That cell should stay empty. Anthropic's Model Safety Disclosure Program on HackerOne is a disclosure program, not a bug bounty, and it does not offer monetary rewards. It remains the right destination for her finding: Anthropic asks people to use it for model safety issues in Claude, which include jailbreaks, prompt injections and harmful outputs. If Leila decides to report, she should review the program policy first for scope, reporting guidelines and what her report needs to include, and then submit it unpaid.